**Q: I'm comparing sandbox vendors for Claude Agent SDK workloads. How much should boot time and billing style matter?**

That depends on your session pattern, meaning how long a container lives relative to the sessions it serves.

Boot time is cold-start latency: the time from creating a sandbox until it is ready to accept the first request. Ephemeral patterns, which create a container per task, need sub-second starts. Long-running patterns, which keep persistent containers, tolerate slower ones.

Billing comes as per-second, per-request, or flat hourly pricing. Per-second pricing suits bursty ephemeral workloads, while hourly pricing suits long-running sessions. A receipt-extraction agent that gets a container per task therefore wants fast starts and, if its jobs arrive in bursts, per-second billing. An always-on email agent can accept a slower start and fits hourly billing.